**I figure Armanino's first Claude product took many months to ship, given it's an accounting firm. True?**

It took far less time than that. Armanino's first AI-powered product went from idea to live production in two weeks, according to Anthropic's case study. The product was a tool that auditors use to request documents from clients, built with Claude on Amazon Bedrock. Armanino's product and engineering team found Claude easy to use, which let them build, test and deploy new capabilities quickly. AJ Yawn, the firm's Partner in Charge for Product and Innovation, put it bluntly: "It's insane how easy it is to power very complex use cases with Claude."